Suppose a user types a new request while an agent is running tools, and the harness relays it as a system message directly after the tool result. On Claude Haiku 5.5 and Claude Sonnet 5.5 that message may be disregarded, because their training against prompt injection via tool results can lead them to see it as untrusted. The form to use keeps the user's words in the `user` message carrying the results, appended as a `text` block following the final `tool_result`.